**On a message thread, are the tool calls that are still in progress exempt from the thread's retention? I figured they'd follow the async tools rules instead.**

They aren't exempt. A running call is one that your application answered with a `tool_result` block whose `status` is `"running"` and hasn't yet closed with a final result. When you use async tools on a message thread, the thread's own retention covers the whole conversation, and running calls are part of it. Message threads aren't eligible for zero data retention (ZDR).

The picture differs without a thread. There, async tools on the Messages API add no storage of their own and are ZDR eligible, subject to the restrictions on Covered Models.